**Briefing: Mintlify and Claude, for Organizations Billed by Anthropic**

*What the product is.* Mintlify appears on the Claude Marketplace under the heading "Self-Updating Documentation Platform," marked as powered by Claude. It is a knowledge platform on which companies write documentation and internal knowledge and share it with customers, internal teams, and AI agents.

*How the docs reach Claude users.* An MCP server, the connection through which Claude can search a site's documentation, comes with every Mintlify site. A company's users can therefore look things up in its docs from Claude while they work.

*How Claude usage can be billed.* Mintlify supports linked billing, a feature that is in beta. It has one stated condition: Anthropic must bill the customer's Claude Platform organization directly. A customer who meets that condition can link the organization in Mintlify, and from then on Anthropic bills the customer for the Claude usage that takes place in Mintlify.

*Ways to pay.* Under linked billing, the customer has two options for that usage. It can use an existing Anthropic commitment, or it can pay as you go.

*Limits to note before linking.* Some credits can't be used for this Claude usage. Linking also does not fold Mintlify's own fees into the Anthropic bill, because any subscription that Mintlify charges is billed separately.